**Building the discovery message for an MCP server**

```json
{"jsonrpc": "2.0", "id": "discover-1", "method": "server/discover", "params": {"_meta": {"io.modelcontextprotocol/protocolVersion": "2026-07-28", "io.modelcontextprotocol/clientInfo": {"name": "ExampleClient", "version": "1.0.0"}, "io.modelcontextprotocol/clientCapabilities": {}}}}
```

With this message, a client called `ExampleClient` asks a Model Context Protocol (MCP) server to describe itself under protocol version 2026-07-28. Like any JSON-RPC request, it carries `jsonrpc: "2.0"` and an `id`. The `method` is fixed to `"server/discover"`, and `params` follows the `RequestParams` type; here it contains only `_meta`, with keys prefixed `io.modelcontextprotocol/`. The schema names this message type `DiscoverRequest`.